A chief of staff at a chain of bakeries is told that the company's new brand guidelines scored 0.82 overall. He needs to tell the owners whether that counts as strong, middling or weak.

The number comes from the aggregate confidence score in the Brand Voice plugin, which Tribe AI built for Claude Cowork. That score is a weighted average of the confidence levels of the individual guideline sections, and the plugin's scoring methodology maps it back to a level with three thresholds:

- 0.85–1.0 = High
- 0.60–0.84 = Medium
- Below 0.60 = Low

A result of 0.82 falls in the Medium band, short of the 0.85 needed for High. A score of exactly 0.60 is still Medium, and anything under it is Low.